**Q: My app uses a player that isn't Bitmovin's. Does the Bitmovin plugin for Claude have anything for adding Bitmovin's analytics tracking to it?**

It does. The `bitmovin-observability-collector-integration` skill integrates the Bitmovin Observability (Analytics) collector into any video player on any platform, according to the plugin's listing in the Claude marketplace. The skill is meant for use whenever a developer wants to add Bitmovin Analytics / Observability tracking. Because its stated scope is any video player, it reaches beyond the Bitmovin Web Player SDK (v8 and Player Web X) that the plugin's headline description focuses on.